**Plugins > Add: uploading or creating your own plugin**

**Add** on the **Plugins** page of Claude Desktop for Claude for Government lets a user install a plugin from its `.zip` file or have Claude build one, but only if administrators allow users to add their own plugins. An uploaded or created plugin is added only on the device in use. Anthropic does not control uploaded plugins, so Claude Desktop displays a notice reminding the user to install only plugins they trust.